An instructional coach reviewing how AI-made classroom materials get built has two questions about a projected math quiz: what will it be called, and which rules decide how it looks? She finds both answers in the k12-check-for-understanding skill from Anthropic's anthropics/k12-teacher-skills repository, which builds a 1–3 item formative check for a math standard.

When the check is made as a slide deck, the skill tells Claude to create the deck from the Slides type and to use the topic as its title. For writing and formatting the deck, Claude is then told to follow the Slides type's own instructions. The styles and HTML templates in the skill's `references/output.md` are not used here, since they apply only when the check is written as files. That document still governs the items' exact wording and order.